A special education co-teacher asks Claude for three versions of a fractions worksheet, matched to students working below, at and above grade level. She would rather no child see a word like "below" at the top of the page.

When a teacher asks for leveled or tiered student materials, the `k12-lesson-plan-creation` skill in the anthropics/k12-teacher-skills repository has Claude label them Group A, Group B and Group C. Group A is for students below grade level, Group B for students at grade level, and Group C for students above grade level. The level wording stays in the teacher-facing documents of the package. The worksheets handed to students carry the group letter, and the co-teacher's own pages are where the levels are named.